Named arguments protect a PHP message-building call during the upgrade to Claude API version `2026-10-21`, while positional arguments do not. The order has flipped so that the role precedes the content:

```php
MessageParam::with('user', 'Hello, Claude');
```

A call that avoids the role argument entirely is also possible on the role's class, for example `UserMessageParam::with('Hello, Claude')`. The reordered methods, each of which returns the class belonging to the given `role`, are `MessageParam::with()` and its beta twin `BetaMessageParam::with()`.